After a result arrives, a host may need to tell whether more turns and results are coming. Release 0.3.243 of the Claude Agent SDK for TypeScript put that information on the result message as a count of user sends still waiting in the queue. The count reflects the moment the result was produced. It is carried in `queued_turn_count`, an optional field that a result may omit.